**Reports V2 (CX Analytics) Compared with Legacy Reports: Zoom Contact Center Scopes**

The granular OAuth scopes reference in the Zoom plugin for Claude lists two groups of Zoom Contact Center reporting endpoints. Every scope (the permission string matched to an endpoint) in both groups is a read scope ending in `:admin`. The groups differ in how finely they divide access.

**Reports V2 (CX Analytics): ten endpoints, ten scopes.** Seven historical dataset endpoints each have a scope of the form `contact_center:read:dataset_<name>:admin`. The resource names are `dataset_queue_performance`, `dataset_flow_performance`, `dataset_disposition`, `dataset_agent_timecard`, `dataset_engagement`, `dataset_outbound_dialer_performance` and `dataset_agent_performance`. Three more endpoints use log scopes with no dataset prefix:

| Endpoint | Scope |
|---|---|
| List operation logs | `contact_center:read:operation_logs:admin` |
| List historical Zoom Phone to Contact Center call journey data | `contact_center:read:call_journey_log:admin` |
| List historical engagement log data | `contact_center:read:engagement_log:admin` |

**Legacy Reports: seven endpoints, four scopes.** Here the reference groups endpoints under report scopes:

| Endpoint | Scope |
|---|---|
| List historical queue's agents reports | `contact_center:read:agent_report:admin` |
| List agent leg reports | `contact_center:read:agent_report:admin` |
| List agent's time sheet reports | `contact_center:read:agent_report:admin` |
| List historical agent reports by queue | `contact_center:read:agent_report:admin` |
| List historical detail reports | `contact_center:read:engagement_report:admin` |
| List agent's status history reports | `contact_center:read:agent_status_report:admin` |
| List historical queue reports | `contact_center:read:queue_report:admin` |

Similar names are easy to confuse across the groups. Engagement appears three times: `dataset_engagement` and `engagement_log` belong to Reports V2, and `engagement_report` belongs to Legacy Reports. Agent time data appears as `dataset_agent_timecard` in Reports V2, while the legacy time sheet endpoint falls under the shared `agent_report` scope.